Sending messages, counting tokens, looking up models and reading the workspace are the minimal permissions for a service that runs synchronous inference in one Claude Platform on AWS workspace. In IAM terms these are `CreateInference`, `CountTokens`, `GetModel`, `ListModels` and `GetWorkspace`. AWS SigV4 signing is assumed; an API key caller needs another `Allow` for `CallWithBearerToken` on `Resource: "*"`. The single-workspace inference statement looks like this:

```json
{
  "Effect": "Allow",
  "Action": [
    "aws-external-anthropic:CreateInference",
    "aws-external-anthropic:CountTokens",
    "aws-external-anthropic:GetModel",
    "aws-external-anthropic:ListModels",
    "aws-external-anthropic:GetWorkspace"
  ],
  "Resource": "arn:aws:aws-external-anthropic:us-west-2:123456789012:workspace/wrkspc_01AbCdEf23GhIj"
}
```